Trimming wordy output from Claude Opus 4.8 tends to work better when the prompt shows a reply of the right concision than when it lists things to avoid or supplies examples of bad replies. Should one pattern stand out, over-explaining for example, add an instruction aimed at preventing it. For an overall reduction in verbosity, this wording can be placed in the prompt:

```text
Provide concise, focused responses. Skip non-essential context, and keep examples minimal.
```